**Task budgets and the prompt cache**

A task budget on Claude Platform is the token allowance that an agent loop's requests share and that the model sees counting down. Changing it partway through a task invalidates the prompt cache, which holds the already-sent prompt prefix for reuse. Uncached input tokens add to time to first token, so a mid-task adjustment carries a latency cost. Settling the budget before the loop starts avoids this invalidation.